**Being in both team groups does not unlock both model ids**

Adding someone to two single-team groups in the identity provider leaves them with access to only one team's model id on Claude apps gateway. In a setup where the `team-platform` policy precedes the `team-data` policy, a member of both ends up restricted to the platform team's allowlist and cannot run sessions on the data team's id. The cause is the gateway's default rule of applying the first policy that matches. A dedicated pair group, with its policy listed above both, avoids this.